`/remote-control` and its command-line form `claude remote-control` gained an optional name argument in Claude Code 2.1.69 (March 5, 2026). The name set a custom session title that was visible in claude.ai/code. With the slash command, the name followed directly:

```
/remote-control My Project
```

With the command-line form, the `--name` flag carried it:

```
claude remote-control --name "My Project"
```

Because the argument was optional, both forms could still be used without a name.